Some people want to understand what they are fixing rather than just follow instructions: which structures in the knee are involved, what mechanical problem causes the pain, and why each exercise is in the plan. Those questions can be asked in the conversation where the routine was created, and Claude will research the biomechanics and link each exercise to the part of the problem it targets. The explanation is not a substitute for medical advice from a doctor or physical therapist.